While drawing the data-flow diagram for a recipe-planning app, a developer marks agent conversations as vanishing once a task finishes and plans no cleanup job. For Claude Managed Agents, which is in beta, that diagram is wrong. Sessions are stateful resources, and a session's transcript persists until you delete it. If the developer wants old meal-planning runs gone, the app has to delete them as a deliberate step.

The same diagram should not label the product as covered by zero data retention (ZDR). Managed Agents is not eligible for ZDR. There is a single exception: self-hosted Managed Agents under Legacy ZDR. An app whose agent runs in cloud sandboxes on Anthropic-managed infrastructure is not self-hosted and falls outside that exception.